**Versions `0x01` and `0x02` side by side**

Versions `0x01` and `0x02` are field lists for leaves, the per-event entries of the Access Transparency transparency log (beta, Claude Compliance API). A version's list is fixed, and it marks every field as required or optional.

| | `0x01` | `0x02` |
| --- | --- | --- |
| Required fields | 11 | the same 11 |
| Optional fields | none | `user_profile_id` |

The shared fields are `id`, `type`, `created_at`, `accessed_at`, `organization_id`, `organization_uuid`, `workspace_id`, `accessor_department`, `reason_code`, `actor`, and `resource_details`. The value of `user_profile_id` is the ID of the user profile that the accessed or preserved data was created under.